**Q: I've written a few simple skills for Claude and want to study something more complex that actually runs in production. Has Anthropic published anything like that?**

It has. The anthropics/skills repository on GitHub includes the document creation and editing skills that power Claude's document capabilities under the hood. They sit in four subfolders: `skills/docx`, `skills/pdf`, `skills/pptx` and `skills/xlsx`. According to the repository's README, these skills are open source under Apache 2.0, as many other skills in the repository are. Anthropic says it shared them with developers as a reference for more complex skills that are actively used in a production AI application, which matches what you are looking for.